A systems administrator at an insurance company looks after the company's mapping platform: accounts, connections, credentials and project folders. A colleague proposes linking that platform to Claude, and he wants to know which housekeeping functions come with the link.

The CARTO listing in the Claude marketplace includes ten administration and management tools:

```
admin_carto
get_workspace_info
organize_projects
delete
manage_users
manage_connections
manage_api_access_tokens
manage_oauth_clients
manage_named_sources
manage_data_observatory_subscriptions
```

Six of the names begin with `manage_` and refer to users, connections, API access tokens, OAuth clients, named sources and data observatory subscriptions. The remaining four are `admin_carto`, `get_workspace_info`, `organize_projects` and `delete`. For an administrator weighing these, CARTO's listing states that Claude operates with the user's existing permissions and that actions are logged and attributable to the user.